**Q: Our schema generator emits extra keywords that aren't standard JSON Schema. Surely Claude Sonnet 5.6 just ignores what it doesn't recognize?**

It doesn't. With structured outputs or strict tools (tools marked `strict: true`), Claude Sonnet 5.6 returns a 400 error for most keywords outside JSON Schema. Strip them before sending.

`nullable` needs a replacement as well as removal. Write an `anyOf` holding the original schema and a null type. For a string field:

```json
{ "anyOf": [{ "type": "string" }, { "type": "null" }] }
```

Mind the timing for tools. Changing a tool's schema while a conversation is running counts as an edit to earlier turns, and such edits return errors by default on Claude Sonnet 5.6.